Inside a hotel group's Java booking platform sits a homemade class that builds URLs and stitches responses together, all to list who is in the group's Anthropic organization. A new maintainer wants it gone.

The Java SDK for Claude Platform replaces it. Releases from August 26, 2026 on include the Admin API, which manages members, workspaces and keys. Java passes options through builders found in `com.anthropic.models.beta.organization.*`; for members, that is `UserListParams`. Calling `.autoPager()` on the list result gives something a plain `for` loop can traverse while further pages are fetched automatically:

```java
var params = UserListParams.builder().limit(10).build();
for (var user : client.beta().organization().users().list(params).autoPager()) { /* ... */ }
```

Each accessor in the chain, from `beta()` to `users()`, is a method call with parentheses.